# Design note: mapping customer records to Claude Platform user profile fields

**Context.** A user profile represents one end customer whose requests we send to the Claude API. This note sets which customer data goes into which field.

**Available fields.** At the top level we can send `access_type`, `name` and `metadata`. Inside `external_user_details` the fields are `entity_type`, `country`, `reference_id`, `onboarded_at`, `account_status`, `name_hash` and `email_hash`. All are optional, with one exception: a customer that buys API access from us needs `access_type` set to `passthrough`.

**Names.** `name` carries the customer's real-world name, and for a company its legal name when known. Where a name can't be shared, `name` stays out and `name_hash` goes in.

**Email.** Only a hash can represent an address, in `email_hash`, since user profiles have no email address field.

**Hashing.** Computing the hashes is our job, and so is choosing the function. Their purpose is to show Anthropic which of our user profiles share a name or an email address, which works only if equal inputs are processed the same way. Every service therefore imports one Python helper. SHA-256 is our choice, not a platform requirement.

```python
import hashlib
import anthropic

def profile_hash(value):
    normalized = " ".join(value.split()).lower()
    return hashlib.sha256(normalized.encode("utf-8")).hexdigest()

client = anthropic.Anthropic()

profile = client.user_profiles.create(
    external_user_details={
        "reference_id": "cust-8f2a1c",
        "email_hash": profile_hash("ops@example.com"),
    },
)
```

The helper collapses whitespace and lowercases before hashing. This call omits `access_type`, so it creates an `application` user profile, the type for a customer who uses our product.

**Excluded data.** Protected health information (PHI) goes in no field, `metadata` included, because the user profiles API isn't a HIPAA-eligible service.